**How many variants fit in one commerce-agents product family**

About sixty variants is the practical ceiling for a single product family in Anthropic's commerce-agents. All of a family's variants come back together in one fenced details result, each as a compact row of 70 to 120 characters, and that result has a default limit of 12,000 characters. Anything beyond the limit is dropped silently, with no error to signal the truncation, so a backend's biggest family needs to be measured against it. The setting that controls this limit is `max_fenced_chars`.